An intern at a film post-production house mentions that a whiteboard photo in the team album shows a long secret string. It belongs to the MCP tunnel through which Claude Enterprise reaches the render-queue servers. The manager suggests watching traffic for a week and acting only if something strange turns up.

Claude Enterprise's leak response for MCP tunnels doesn't wait for that kind of evidence. Either of two conditions starts it: a connect token or setup token is found where others can read it, or there is a suspicion that someone copied one. The photo meets the first condition, whether or not anybody used the string.

Waiting has a cost, since a copied connect token could let someone take requests meant for the MCP servers. An Owner (Owner or Primary Owner) opens the tunnel's page from **Organization settings > Tunnels** and begins right away.